# Model profile: Claude Sonnet 5.5 for coding agents

**Lineage.** On Anthropic's SWE-bench Pro subset, at default effort, the step from Claude Sonnet 4.6 to Claude Sonnet 5 added 5 points and cost 16% less per solved task. The step to Claude Sonnet 5.5 added about 10 more points. Other families improved differently: Claude Fable 5 to Claude Fable 5.1 held about the same score for 43% less per solved task. Scores on this subset are not comparable to the public leaderboard.

**Default effort.** Effort, the Claude API parameter for how much the model thinks, calls tools and checks itself, defaults to `high` for Claude Sonnet 5.5 on the Messages API. Claude Fable 5.2 and Claude Opus 5 share that default; Claude Opus 5.5 uses `medium`. Because defaults and the thinking done at each level can differ by model, sweep effort again after any upgrade.

**Below the default.** Long-horizon coding makes effort a real tradeoff. Claude Sonnet 5.5 at `medium` scored about 7 points lower than at `high` on the SWE-bench Pro subset, for about 59% of the cost per task. For comparison, Claude Opus 5.5 on that subset solved 87.4% at `low` ($0.11 USD per task), 92.8% at `medium` ($0.21 USD), 95.3% at `high` ($0.29 USD), and 96.7% at `xhigh` ($0.74 USD, a single run).

**Above the default.** At `xhigh` and `max`, Claude Sonnet 5.5 can begin rounds of review on its own once the task is finished, which uses extra time and tokens. To keep that work on the task, take the prompt listed under "Thoroughness at `xhigh` and `max` effort" in the Prompting Claude Sonnet 5.5 guide and add it to the system prompt.